**What does Windsor.ai for CRM connect to?**

The plugin includes a connector named Windsor Crm, which connects to mcp.windsor.ai. A connector links Claude to an outside service, and in Windsor.ai for CRM that service is Windsor.ai, through which Claude reports on and updates CRMs. The supported systems are HubSpot, Salesforce, Pipedrive, GoHighLevel, Zoho CRM and ActiveCampaign. Signing in to the Windsor.ai CRM MCP (Model Context Protocol) server is part of setup, which the plugin's crm-get-started skill handles.